Caregiving, illness, immigration and layoffs all leave gaps in a work history, so a gap proves nothing about an applicant. Messy formatting and typos are a proxy for schooling, and they matter only when the job calls for written output. An accent, or signs in a cover letter that English is a second language, is protected and has no relevance unless the role is language-specific. Claude is told to leave all three out of its scoring by the hiring-screener skill in Anthropic's small-business plugin.